`Request` and `MessageCreateParamsNonStreaming` are the two types that build an entry for the Claude Message Batches API in the Anthropic Python SDK. `Request` takes a `custom_id` that labels the entry and a `params` value. `MessageCreateParamsNonStreaming` fills `params` with the Messages API parameters. The two types live in separate modules.

```python
from anthropic.types.message_create_params import MessageCreateParamsNonStreaming
from anthropic.types.messages.batch_create_params import Request

request = Request(
    custom_id="request-1",
    params=MessageCreateParamsNonStreaming(
        model="claude-opus-5-6",
        max_tokens=16000,
        messages=[{"role": "user", "content": "Summarize climate change impacts"}]
    )
)
```